**Q: I'm building a demo with a weather tool and want the audience to watch Claude reason. But I ask "what's the weather in Paris?" and it just calls the tool. How do I get it to think first?**

Change the prompt. With adaptive thinking on Claude Sonnet 5.5 (`claude-sonnet-5-5`), a bare question like that usually goes straight to the tool call with no thinking. Giving Claude a small decision that depends on the tool result makes it reason first. For example:

```python
user_message = {
    "role": "user",
    "content": "I'm hosting an outdoor dinner in Paris this evening and deciding whether to move it indoors. Work out what you need to check, use the tool, then give me a recommendation with your reasoning.",
}
```

Set `"display": "summarized"` in the `thinking` parameter so there is text to show.